# System properties versus environment variables in the Anthropic Java SDK

`AnthropicOkHttpClient.fromEnv()` creates a Claude API client from settings held outside the program. Despite its name, it looks in two places: Java system properties and environment variables. Each setting has a name in both.

| Setting | System property | Environment variable |
| --- | --- | --- |
| API key | `anthropic.apiKey` | `ANTHROPIC_API_KEY` |
| Auth token | `anthropic.authToken` | `ANTHROPIC_AUTH_TOKEN` |
| Base URL | `anthropic.baseUrl` | `ANTHROPIC_BASE_URL` |

## When both are set

The system property wins over the environment variable in its row. If `anthropic.baseUrl` and `ANTHROPIC_BASE_URL` disagree, the client uses the value of `anthropic.baseUrl`.

## Which one suits a credential

For an API key or auth token set outside the code, prefer the environment variable to a `-D` flag. Other users of the same computer might be able to read the command line.

## When neither is used

External settings are one of three configuration routes. The second sets the key by hand with `AnthropicOkHttpClient.builder().apiKey("my-anthropic-api-key").build()`. The third blends the first two:

```java
AnthropicClient client = AnthropicOkHttpClient.builder()
    .fromEnv()
    .apiKey("my-anthropic-api-key")
    .build();
```

An API key is also not the only way to authenticate. Workload Identity Federation is among the supported options, and `fromEnv()` can locate a credential from federation or from a CLI sign-in. To pass a credential explicitly, hand `authToken()` an access token, such as one that federation issues, or hand `apiKey()` a Developer API key.